A construction-bid estimator is moving from the Claude API to Claude Platform on AWS. It caches thick specification documents and currently uses Claude Mythos 5.1 and Claude Opus 5.6. Its own code retries refusals on another model at a discount, and the team wants to know whether that survives the move.

It survives for one of the two models. The discount is fallback credit, a Messages API beta enabled with the `fallback-credit-2026-07-01` header, in which the retry carries the refusal's `fallback_credit_token`. Claude Platform on AWS offers it for eight models: Claude Fable 5.2, Claude Fable 5.1, Claude Fable 5, Claude Opus 5.6, Claude Opus 5.5, Claude Opus 5, Claude Sonnet 5.6, and Claude Sonnet 5.5.

Claude Opus 5.6 is among the eight. Claude Mythos 5.1 is not, and neither is Claude Mythos 5.2, although both have fallback credit on the Claude API.